**Saving a note to a memory store from the shell on Google Cloud**

Suppose a script needs to save notes at `/projects/foo/notes.md` in a memory store, using Claude on Google Cloud (Anthropic managed). After the project, workspace and `memstore_...` ID variables are set, one curl request does it:

```bash
curl https://claude.googleapis.com/v1/projects/$ANTHROPIC_GOOGLE_CLOUD_PROJECT/locations/global/workspaces/$ANTHROPIC_GOOGLE_CLOUD_WORKSPACE_ID/invoke/v1/memory_stores/$MEMORY_STORE_ID/memories \
    -H 'Content-Type: application/json' \
    -H 'anthropic-version: 2026-10-21' \
    -H 'anthropic-beta: agent-memory-2026-07-22' \
    -H "Authorization: Bearer $(gcloud auth application-default print-access-token)" \
    -d '{"content": "Project notes", "path": "/projects/foo/notes.md"}'
```

Authentication comes from a gcloud access token. The operation being invoked is the Claude API's beta Create a Memory endpoint.